Priya, a senior accountant, has just finished sitting with the order-to-cash team and has pages of notes on how invoices move from order entry to payment. Her usual next step is a week of turning those notes into three documents by hand for the Sarbanes-Oxley (SOX) file.

SOX and controls documentation is a finance use case for Claude Cowork, and its estimated time is 10 minutes. From a process's walkthrough notes, Claude drafts three things: a process narrative that describes how the process runs, a risk and control matrix (RCM) that maps each risk to its control, owner and frequency, and a flowchart. Priya puts her notes in a folder, gives Claude access to that folder in the Claude desktop app, and asks for all three. She then reviews the drafts.